**I've seen MCP Registry entries that list a URL and an npm package for the same server. What's the point of giving both?**

The purpose is choice for the MCP host application. When a publisher includes both `remotes` and `packages` in a `server.json`, host applications can pick the method of installation they prefer. The `remotes` property covers the remote route, for example a Streamable HTTP endpoint at `https://email.example.com/mcp`. The `packages` property covers the non-remote route, for example the npm package `@example/email-integration-mcp` using the `stdio` transport. A publisher whose server is remote only can leave `packages` out. The MCP Registry is in preview, and breaking changes or data resets may occur before general availability.